"Generate memory from chats" and "Generate memory from chat history" are two similarly named Claude settings that identify which memory version an account has. In the updated Settings layout, "Generate memory from chats" under Settings > Your Claude means the new memory experience, while "Generate memory from chat history" means the legacy memory experience. The location of the memory page is another signal: Settings > Memory indicates the new experience, and Memory inside Settings > Capabilities indicates the legacy one.